**Decision guide: Claude Compliance API integrations for identity and access questions**

The Claude Compliance API, available to Claude Enterprise plans and Claude Platform customers, lets security vendors bring Claude activity into their own products. Four of those integrations approach Claude through identity, and each answers a different question.

*Which accounts and keys carry risk?* Look at Okta. Its integration places Claude usage inside Okta Identity Security Posture Management and reads it against signals from other identity platforms, SaaS tools, and cloud providers. It detects misconfigurations and risks such as overprivileged users, dormant accounts, and unused admin keys, and teams remediate them by severity. Check access first: Okta's offering is announced as soon available in beta, only to select customers who use Okta Identity Security Posture Management with either Claude Enterprise or Claude Platform.

*What can Claude agents reach, and can that be narrowed?* Consider Opal Security. It shows security and identity and access management (IAM) teams how the organization uses Claude, including Model Context Protocol (MCP) server connections and API keys. It tightens agent reach by adjusting entitlements in the connected systems.

*Who has access to which AI workspaces, and what sensitive data sits there?* Orca Security extends its unified platform to Claude Enterprise with visibility into Claude identities, access, AI workspaces, and the sensitive data within them. Teams use that view to surface risk, enforce least privilege, and track compliance.

*Which person shared which data?* MIND, from Mind Security Inc, discovers Claude usage across the organization, correlates it with user identities, and classifies the data in chats and files. Data risk in Claude then appears next to SaaS, endpoint, and GenAI activity.